Obtaining a Server-to-Server OAuth access token from Zoom, as the Zoom plugin for Claude demonstrates it, means posting a form-encoded request to `https://zoom.us/oauth/token`. The grant type is `account_credentials`, the `account_id` field carries the value of the `ZOOM_ACCOUNT_ID` environment variable, and the request declares `'Content-Type': 'application/x-www-form-urlencoded'`. In the plugin's example "S2S OAuth with Redis Caching (Production Pattern)", the async function that makes this call is named `getToken`.